Reporting that one Claude configuration costs a given fraction of another holds up better than quoting the amount each one cost per run. The amount hangs on the accounting, because a harness ledger and the Claude API can count cached tokens differently. The fraction is sturdier on one condition: both model and effort pairings must be costed by the same method. That is a ratio on a shared billing basis, the more robust figure for comparing them.